Four similar-looking files sit in a `data/` folder, and the developer of a print shop's order-status bot is about to upload the wrong one. They came from the manual Docker Compose install of MCP tunnels on Claude Platform (research preview), which creates two RSA 2048 certificates, each with a key.

| | Certificate authority (CA) | Server certificate |
|---|---|---|
| Files | `data/ca.crt`, `data/ca.key` | `data/tls.crt`, `data/tls.key` |
| Subject | `CN=mcp-tunnel-ca` | `CN=${TUNNEL_DOMAIN}` |
| Signed by | itself | the CA |
| Validity | 3650 days | 90 days |

The file to register in the Claude Console is `data/ca.crt`, because Anthropic verifies the proxy's inner TLS handshake against that CA. The server pair belongs in `config/mcp-proxy.yaml`, as `cert_file: /data/tls.crt` and `key_file: /data/tls.key` under `tls`. The much shorter lifetime of the server certificate makes its expiry the first date to note.